**Q: My client implements MCP Tasks, but I don't want to use it against a server that can't handle it. How can I tell what a given server supports?**

Read the `extensions` in the server's `server/discover` response. That is where a Model Context Protocol (MCP) client learns which extensions an MCP server supports. In your case, you are checking for Tasks (`io.modelcontextprotocol/tasks`), the extension for asynchronous execution of long-running operations. MCP extensions are always opt-in, so a client uses one only if both sides declare it. Your own side of that goes in the `extensions` field of the `io.modelcontextprotocol/clientCapabilities` that the client sends in each request's `_meta`.